A tunnel client log entry of `HTTP 401 Unauthorized` on a Claude Enterprise MCP tunnel is handled by checking the token's status on the tunnel's page, under **Organization settings > Tunnels** in claude.ai, and then replacing the connect token. Sometimes the stored credential turns out to be a setup token or another kind of key. That credential is still valid, so revoke it, but check for other uses first, because revoking cuts off anything else that relies on it.